**Q: Under what circumstances do `audience` and `applies_to_all_workspaces` actually belong on a federation rule?**

Each has one condition in Workload Identity Federation for the Claude API.

Set `audience` only if your workloads mint their identity tokens with a custom audience. If they don't, leave it out.

Choose `applies_to_all_workspaces` only when the rule must apply to every workspace in the organization. Otherwise prefer `workspace_id`, which in Anthropic's Terraform provider looks like this inside an `anthropic_federation_rule`:

```hcl
workspace_id = anthropic_workspace.research.id
```

If a rule does cover all workspaces or more than one, the federation profile file that your pipeline uses names the workspace to work in through its own `workspace_id` setting.